One action per turn is not a safe assumption for computer use on Claude Opus 5.6. A loop that stops after handling a single action leaves the others unprocessed whenever the model sends several together. When moving an agent from an earlier version such as `computer_20251124`, update it to handle every `tool_use` block in the turn. That update is one of the steps in adopting the `computer_toolset_20260801` toolset.